`BashSession` in Anthropic's Python example for the Claude API bash tool wraps one long-lived bash process, and all commands go through that process. Sharing it is what preserves state between calls:

```python
bash_session = BashSession()
print(bash_session.execute_command("cd /tmp && pwd"))
print(bash_session.execute_command("pwd"))  # still /tmp
```

The second call reports `/tmp` because the directory change from the first call is still in effect. Claude can build on this across tool calls in a multistep task: install a package, create a script, then run the script it just created.